**`AWS_ROLE_TO_ASSUME` in Claude Code GitHub Actions**

`AWS_ROLE_TO_ASSUME` is the repository secret that the Claude Code GitHub Action workflow needs when inference runs through Amazon Bedrock instead of the Claude API. Its value is the ARN of an IAM role that trusts the OpenID Connect (OIDC) token GitHub issues to the workflow. Add it in the repository where the action runs. The workflow's AWS credentials step reads it like this:

```yaml
role-to-assume: ${{ secrets.AWS_ROLE_TO_ASSUME }}
```

Because the secret identifies a role, the repository holds no long-lived AWS credential.